Editors at a fact-checking desk want each lookup made by Claude itself, with no program sifting the results first. Their developer uses the Messages API web search tool at version `web_search_20260318`.

The `allowed_callers` field controls this, and every web search version accepts it. It decides whether Claude calls the search directly or from code execution through dynamic filtering, in which Claude writes and runs code that trims results before they reach the context window. Dynamic filtering is available with Claude 4.6 and later models and Claude Mythos Preview.

From `web_search_20260209` onward the default is `["code_execution_20260120"]` instead of `["direct"]`, so the desk overrides it:

```json
{
  "type": "web_search_20260318",
  "name": "web_search",
  "allowed_callers": ["direct"]
}
```

Models without support for programmatic tool calling require this setting on these versions. If it is missing, the API returns a 400 error that says to set it.